# How to map a platform's catalog into a commerce-agents backend

These steps follow the rules that `/scaffold-commerce-agent`, a command in the commerce-builder plugin (anthropics/commerce-agents), sets for the backend it generates. The backend is the class that connects the agent to a store's systems.

1. **Pass ids through.** Treat each id as an opaque string and leave it unchanged. A platform's global ids work as product, listing, variant, and change ids even when they contain `/` or `:`. For a write the platform deduplicates, derive the idempotency key from the session id and a hash of the cart lines.

2. **Return families.** `get_product_details` and `get_listing` return a family with `options` and its `variants`; each variant has `option_values` and `variant_of`. Map the platform's model with the table in `docs/backends.md`, and state in the docstring which platform object became which shape and which id a one-variant product carries. Split a family that exceeds the size limit by its leading option.

3. **Refuse out-of-stock variants.** `add_to_cart` raises `Unavailable` and names the siblings that are in stock.

4. **Keep the schema as it is.** Put domain search dimensions in `SearchFilters.attributes` and describe them in `domain_search_notes`. A price that depends on the request, a date, or an account states its context in `Product.attributes`. Where several sellers offer one item, return the offer the backend would sell.

5. **Report gaps as gaps.** A figure the platform does not have comes back as `None` with a `note`; zero is never used for it. Derive alerts and issues from stock and orders when the platform has no object for them, or return them empty with a `note`. Record store-wide gaps as `DataLimitation` entries in the `limitations` list of `get_merchant_context`.